# Readiness review: putting Claude Code under the Enterprise Admin Console

Answer these questions before a Claude Desktop third-party (3P) organization starts managing Claude Code in the terminal and VS Code from the Enterprise Admin Console.

**Who is doing the setup, and for whom?** The administrator has to be an Owner or Primary Owner, and the developers have to be members of the organization.

**Which provider is saved?** The **Connection** page under **Organization settings > Desktop 3P** must already be saved. Claude Platform on AWS and Claude Models on Google Cloud (Anthropic managed) are excluded as providers.

**What version is installed?** The minimum is Claude Code 2.1.336, with the VS Code extension at the same version. Anything earlier follows only part of the console or ignores it. In-app Google, Workforce Identity, and Entra ID sign-in call for a later version, so prepare in-app sign-in before developers update.

**How was it installed?** Homebrew's `claude-code` cask and the apt, dnf, and apk commands in Claude Code's docs use the `stable` release channel, which trails `latest` by about a week. Unless `stable` already has the version you need, those developers move to `latest`.

**Are there scripts?** A **Helper script** (**Connection** page) or **OTLP headers helper script** (**Telemetry & updates** page) must be installed for Claude Code in the terminal, where a script that runs in Claude Desktop can fail.

**Is the network open?** Terminals need `api.anthropic.com`, `platform.claude.com`, and your OpenTelemetry collector if you set one. Browsers need `claude.com`, `claude.ai`, `assets-proxy.anthropic.com`, `platform.claude.com`, `captcha.claudeusercontent.com`, `hcaptcha.com`, `*.hcaptcha.com`, and `challenges.cloudflare.com`. Single sign-on adds `api.workos.com`, `auth.workos.com`, and `sso.claude.com` to the browser list.